**Q: Main uses of Claude in quant research? Short list, please.**

Anthropic's guide "The AI Investment Firm" names four main use cases for Claude in front-office quantitative research:

1. Exploring and backtesting signals in the firm's data and tools, with Claude Code running inside the research codebase.
2. Replicating papers on internal data, starting from a PDF that a researcher hands over.
3. Running the research loop with agents, which propose hypotheses, test signal code and score the results for researchers to review.
4. Querying an analyst assistant in plain English, which some firms have built in-house on Claude.

A backtest, in the first item, is a test of a signal on historical data.